The `cold-start-interview` skill in Anthropic's ip-legal plugin includes a migration step for the practice profile. It applies when a populated CLAUDE.md, one with no `[PLACEHOLDER]` markers, exists at the old cache path but not at the config path. Claude is then told to copy it across and show the user what was migrated.

Old cache path:

```
~/.claude/plugins/cache/claude-for-legal/ip-legal/*/CLAUDE.md
```

Config path:

```
~/.claude/plugins/config/claude-for-legal/ip-legal/CLAUDE.md
```